Every morning Aiko opens her team's pull requests by hand before standup. She works in the terminal all day and would rather not fill in a web form to automate the chore.

The `/schedule` command in a Claude Code CLI session, also available as `/routines`, creates a cloud scheduled task through conversation. Such a task is a saved configuration that runs automatically in the cloud, in research preview on Pro, Max, Ultra, Team and Enterprise plans. She can pass a description directly, for recurring or one-off work:

```text
/schedule daily PR review at 9am
/schedule clean up feature flag in one week
```

Claude walks through the same information that the web dialog collects and saves the task to her account. If Claude answers that she needs to authenticate, or that it can't connect to her remote claude.ai account, no task was created.